`srt-proxy`, the standalone HTTP proxy in Anthropic's Sandbox Runtime (srt), is typically started by its host with four inherited file descriptors and a list of headers to strip:

```sh
# fd 3: lifeline, fd 4: listening socket, fd 5: decider socket, fd 6: CA pipe
srt-proxy --lifeline-fd 3 --listen-fd 4 --decider-fd 5 --ca-fd 6 \
  --strip-response-header set-cookie set-cookie2
```

The decider is the host's process that allows or denies each request. `--strip-response-header <names...>` takes one or more response header names that are never passed back to the client, here `set-cookie` and `set-cookie2`.